Linked billing, a Claude Platform OAuth feature in beta on the Claude API, supports 20 Claude models:

- Fable: `claude-fable-5-2`, `claude-fable-5-1`, `claude-fable-5`
- Mythos: `claude-mythos-5-2`, `claude-mythos-5-1`, `claude-mythos-5`, `claude-mythos-preview`
- Opus: `claude-opus-5-6`, `claude-opus-5-5`, `claude-opus-5`, `claude-opus-4-8`, `claude-opus-4-7`, `claude-opus-4-6`, `claude-opus-4-5-20251101`
- Sonnet: `claude-sonnet-5-6`, `claude-sonnet-5-5`, `claude-sonnet-5`, `claude-sonnet-4-6`
- Haiku: `claude-haiku-5-5`, `claude-haiku-4-5-20251001`